**Interpreting the combined score**

The combined score in a Claude prompt evaluation merges the model grader and code grader results, so it reflects both the semantic quality and the technical correctness of generated code. A single score in isolation does not say much. Treat it as a baseline, then compare scores as the prompt design changes to see whether the changes lead to better, more reliable code generation.